**First suspects when a Claude for Government connector won't connect**

An MCP server address that the member's device can't reach, a registered app whose redirect URI entry is missing, and a callback port occupied by another program are the first causes to rule out when a Claude for Government connector fails in Claude Desktop. They aren't the only possible causes, but troubleshooting begins with them. The member sees the failure after using **Connect**, in the message "Connection to server failed. You can try again."